**Where the 535 tokens went**

A Claude API response reports 412 input tokens and 264 output tokens at the top of `usage`, yet two models handled the request under server-side fallback (beta). Those figures match the model that answered, whose entry has `"type": "fallback_message"`. Before it, `claude-fable-5` declined, and its numbers sit in a separate entry:

```json
{
  "type": "message",
  "model": "claude-fable-5",
  "input_tokens": 535,
  "output_tokens": 0,
  "cache_read_input_tokens": 0,
  "cache_creation_input_tokens": 0
}
```

The 535 is not added to the 412. It appears only as the first item of `usage.iterations`, ahead of the answering attempt.